**Partly completed group removals in the Claude Compliance API**

A request that removes several members from a group can fail after some of those members are already gone. Reading such a failure as "nobody was removed" would therefore be a mistake. The compliance activity feed, served by `GET /v1/compliance/activities`, labels this outcome `group_member_removal_failed`. It is a different type from `group_member_removed`, which reports that one or more members were taken out of a group.